A supermarket group's platform engineer runs user-administration jobs against the Admin API all night. She now has to schedule a plugin audit and a batch of plugin releases, and she assumes that they must squeeze into a gap between those jobs. A colleague suggests issuing a second key to double the throughput.

Neither step is useful. The Plugins API for Claude Enterprise has its own limits, separate from the organization's other Admin API limits: 300 read requests per minute and 60 write requests per minute. Both apply per organization and are counted across all of its API keys, so a second key adds nothing.

She paces the audit and the release batch against those two figures, counting every tool that calls the Plugins API. A request over a limit returns `429 Too Many Requests` with a `retry-after` header in seconds.